# Runbook: "Anthropic could not assume the verify role"

**Test setup** is the Claude Console check that confirms a customer-owned Amazon S3 bucket for Enterprise Frontier Safeguards (EFS, in beta). One problem can fail several checks together. The first message begins "Anthropic could not assume the verify role", and the rest say that a role "must have the setup template's trust policy". Even a setup built exactly as instructed can show this.

A different message, saying Anthropic couldn't run the test, calls for waiting a few minutes and testing again. Report it to your Anthropic account team if it keeps coming back.

**Branch A: fixed role names (such as `anthropic-efs-ingest`) and no previous pass.** An earlier setup file produced this, and role changes can't rescue it. Delete the storage destination, then restart **Connect storage** with a new bucket name and the dialog's file or values. Use a new Terraform folder rather than applying in the old one. The earlier roles, if no other bucket uses them, and then the unused bucket can be removed.

**Branch B: names aren't fixed, or the bucket passed before.**

1. Confirm that the AWS setup finished with the dialog's file or values.
2. Compare the AWS account ID and region you entered with where you deployed. Changing either means deleting the storage destination and connecting a new one.
3. If the file came from elsewhere, replace the destination, choose a new bucket name, and use the dialog's file.
4. Confirm that the command ran unedited, so the external ID and role names are right. For a changed organization ID, run it again, unless your CloudFormation stack's name differs from the command's. If Terraform halts over the changed ID, its message tells you what to add.